**How `events/stream` mirrors `subscriptions/listen`**

`events/stream`, the push delivery request of the Model Context Protocol (MCP) Events extension, is separate from `subscriptions/listen` but follows its conventions. SEP-3415 (created 2026-10-05, Final) names three. The confirmation comes first. Every notification carries `io.modelcontextprotocol/subscriptionId`. A graceful close ends with an empty result. Matching these conventions allows SDKs to share the machinery between the two request types.